Aisha is a security engineer who wants each pull request reviewed automatically. Her draft instruction is a single sentence, "Review this PR for security issues," and she wonders whether that is enough for Claude to tell which pull request is meant.

The Claude Code Action migration guide marks this as important for v1.0: for PR reviews, always include the repository and PR context in the `prompt`, the input that holds the task text. The stated reason is that this ensures Claude knows which PR to review. The guide's format puts two lines built from GitHub context variables ahead of the task:

```yaml
prompt: |
  REPO: ${{ github.repository }}
  PR NUMBER: ${{ github.event.pull_request.number }}

  Review this PR for security issues
```

The guide also recommends this standard `REPO:` and `PR NUMBER:` format for consistency.